An integration that calls the Claude API in a single workspace should stay confined to that workspace after its legacy workspace key is replaced. The control for this is the scope of the new personal or service account key: pick the old key's workspace, and go wider only if the integration uses several workspaces. Who creates the key also matters. For a service account key, the type suited to shared or unattended workloads, the request goes to an organization admin.